**A failing `tool_used: Skill` grader with `Δ` near zero**

In Claude Code's `claude plugin eval`, a `tool_used` grader counts calls to a named tool, and `Δ` compares runs with the plugin against runs without it. When the plugin did load, `Δ` is still close to zero, and the `tool_used: Skill` grader fails, the result is usually a real finding about the plugin. It indicates that the skill's `description` doesn't trigger on the way the case's prompt is phrased. Adjust the description, then run the same suite again.